**All calls failing, nothing strange on the tunnel page, but our CA has been revoked**

*New to this. We checked our Claude Enterprise MCP tunnel and recognized every certificate and token. A connect token did leak, though. Will calls come back by themselves?*

They won't. When the check finds no unknown certificate or token but shows that your certificate authority (CA) was revoked, calls fail until the CA is replaced.

Because a connect token leaked, have new connect tokens deployed first. After that, the Owner asks the engineer who runs the tunnel stack to follow the "If the CA was revoked" procedure. Without a leaked connect token, you would go straight to that procedure. This path applies only when nothing is unknown; an unknown certificate or token means responding to a compromised tunnel.